**Deciding who sees how much**

A junior M&A counsel must update a board member, the executive running the transaction and the reviewers, all on the same day. She is unsure how much detail each should get.

The deal-team-summary skill in the corporate-legal plugin (Anthropic's anthropics/claude-for-legal repository) sets three default audience tiers. Findings are rated red, yellow or green by severity.

- **Board / exec sponsor:** gets the top 3-5 material issues, the price/structure impact and decision items. It doesn't get category detail, green findings or process.
- **Deal lead:** gets all reds, all yellows, progress, decision items and next steps. It doesn't get green finding detail.
- **Working team:** gets everything, including full findings, status by category and gaps, with nothing withheld.

These are defaults; the plugin's `CLAUDE.md` records what the business reads and what is for the file. If the audience isn't obvious, the skill tells Claude to ask which tier applies.